A researcher is debugging a long automated browsing run and finds a viewport capture he did not expect. He wants to tell whether the model asked for it itself or whether something else triggered it on the model's behalf.

The answer can be in the tool use block, the object that records a tool call in the Claude Platform's beta Messages API. Browser tool use blocks, such as `BetaBrowserScreenshotToolUseBlock` for the `screenshot` tool, have a `caller` field of type `BetaToolUseCaller`. It says which party invoked the tool call: the model directly, or a server tool acting on its behalf. The same field appears on the blocks for `read_network`, `read_page` and `right_click`. Since `caller` is optional, his logging code has to handle blocks in which it is absent.